Does the repository belong on the agent or on the session in Claude Managed Agents? It belongs on the session. The agent object holds the model, system prompt and tools, while the code to work on is named when a session starts, as a `github_repository` entry in the `resources` argument of `client.beta.sessions.create`. In this Python call, `repo` is that entry's dict:

```python
session = client.beta.sessions.create(
    agent=agent.id,
    environment_id=environment.id,
    async_tools={"type": "enabled"},
    title="Code review session",
    resources=[repo],
)
```